A freelance developer builds chat widgets for restaurants and keeps her Claude API key in a secret manager. She has been copying it out and pasting it into terminal commands, and she wants the `ant` CLI to receive it directly.

In `ant` CLI 2.0.0, where the `--api-key` flag is removed, `--api-key-stdin` reads the key from standard input. The secret manager's output can be piped straight in:

```bash
op read op://vault/anthropic/api-key | ant --api-key-stdin models list
```

The key itself never appears as a value on the command line. For an authentication token, `--auth-token-stdin` does the same job.

One limit affects commands that send a request body. Both flags consume all of standard input, which leaves no room to pipe a body in as well. A command that uses either flag takes its request body from flags, so she rewrites any command that used to pipe one in.